A real-estate agent closes a listing assistant halfway through a virtual-staging job and reopens the chat the next morning. The job was dropped overnight, but the assistant, built on `claude-opus-5-6`, behaves as if furnished photos were still coming.

The cause sits in the stored history. With async tools on the Claude Messages API, the application answered the staging call with a `tool_result` whose `status` is `"running"`, and it never sent a later one. The API reads a call's state only from the conversation, so when the conversation is sent again, the call still looks active, and Claude might wait for a result that never arrives.

When the application stops working on a conversation, it should check each running call. If the real outcome can still be sent, the call can stay open. Otherwise, the application adds a `failed` result for that call to `messages` and stops the staging work in its own code.